### `list_changed` notifications in Claude Code

`list_changed` is the notification that a Model Context Protocol (MCP) server sends after changing the tools, prompts, or resources it offers while connected. How Claude Code responds depends on the kind of session. In an interactive terminal session, Claude Code fetches the updated list from that server, so no reconnect is needed. In non-interactive mode with the `-p` flag, and in the Agent SDK, Claude Code refreshes only the tool list when the notification arrives.